If you come across a plugin while browsing claude.com/marketplace and want it in Claude Code, you don't need to compose the install command by hand. The site can copy the shell version for you, which has the shape `claude plugin install <name>@claude-plugins-official`, where `<name>` is the plugin's name. The control that copies it is the plugin's **Claude Code** button.